**Thread retrieval responses and their cost figures**

A thread retrieval response in Claude Managed Agents (beta) includes a `usage` object for that thread, with `list_cost` and `active_seconds` priced for the thread itself. These numbers differ from the session's in two ways: each thread's figures are rounded on their own, and they leave out the session's running-time cost. Their sum therefore doesn't exactly match the session's `list_cost`. Budget enforcement relies on the session figure, never on the per-thread values.